Three near-identical Python helpers have piled up in the tooling repository of a bike-share operator. One prints the robot accounts in its Anthropic organization, one prints the trusted token sources, and one prints the rules connecting them. The developer wants a single loop.

The Claude Platform Admin API makes that easy in the Python SDK (releases from August 26, 2026 on). The accessors `client.beta.organization.service_accounts`, `client.beta.organization.federation.issuers` and `client.beta.organization.federation.rules` share the same three methods: `create`, `list` and `archive`.

```python
org = client.beta.organization
for accessor in (org.service_accounts, org.federation.issuers, org.federation.rules):
    for item in accessor.list():
        print(item)
```

The credential requirement is shared too. Each of the three needs an `org:admin` OAuth bearer token, which the default client reads from `ANTHROPIC_AUTH_TOKEN`; an API key is refused. If `ANTHROPIC_API_KEY` is also set, the SDK uses the API key, so the developer unsets it before running the loop.